**Configured apps** is the Google Admin console list where an administrator with the **Service Settings** privilege adds the Claude Console of Claude Models on Google Cloud (Anthropic managed) as a new app. Reach it through **Security > Access and data control > API controls** and **Manage App Access**. Click **Configure new app**, enter this client ID, and click **Search**:

```text
713353885684-ipfv4m15r2hpjl35kb76napu1lghk3mc.apps.googleusercontent.com
```

Click the app in the results. Pick a **Scope** and click **Continue**, pick an **Access to Google data** level and click **Continue**, then review everything and click **Finish**.